The Zoom plugin's design guidance for Android apps on the Zoom Video SDK says: "Drive UI from SDK event streams to avoid stale participant state." The streams in question are the events that the SDK emits, which the plugin's architecture shows as participant and media events flowing to the Android UI layer. This partner-built plugin for Claude lives in the knowledge-work-plugins repository that Anthropic publishes on GitHub.